Two workspaces at a game studio use the Claude API. One drafts character dialogue and is set up for Enterprise Frontier Safeguards (EFS, in beta). The other summarizes playtest notes and remains on Anthropic-managed storage, where Anthropic stores encrypted copies of prompts and responses. A producer asks who might look at something flagged in the second workspace.

The answer depends on the Anthropic Human Review setting. On Anthropic-managed storage with Anthropic Human Review on, a small, specialized team at Anthropic can review what automated safety monitoring finds. That monitoring consists of automated systems looking for misuse patterns across many requests, and no person sees content at that step itself.

The dialogue workspace differs, since Anthropic Human Review is always off with EFS. For the playtest workspace, Claude Platform offers turning off Anthropic Human Review as an additional control, and a change takes up to 2 hours to apply.